Tomás wrote an alert that fires whenever a Claude Code request is logged without a team name. It now goes off each morning as developers open Claude Code, although everyone's team setting is correct, and the flagged entries are tiny.

Those entries are `spend.metered` events, the records of tokens and cost in the Claude apps gateway's audit log. Claude Code performs a usage-limits check, for example at startup, and that check produces an event of its own. It has no group and shows one output token at most.

Tomás can disregard that event when he investigates spend missing from a group's total. The events worth his attention are the developer's other requests with no `billing_group` field, which he should inspect for a `billing_group_ignored` field.